# Review: a draft runbook for the Claude Code Discord channel

The Discord channel is a Claude Code plugin (research preview, requires Bun) that pushes messages from a Discord bot into an open session through an MCP server. A teammate submitted this draft:

```
1. Developer Portal: New Application, Bot section, copy token
2. URL Generator: bot scope, Send Messages, open URL
3. /plugin install discord@claude-plugins-official
4. /discord:configure <token>
5. DM the bot, then /discord:access pair <code>
```

**Prerequisites.** State that channels need claude.ai or Console API key authentication and feature-flag fetching on, that Team and Enterprise organizations must enable them, and that Amazon Bedrock, Google Cloud's Agent Platform and Microsoft Foundry are excluded.

**Step 1.** Spell out the Bot section: create a username, click **Reset Token**, copy the token. The draft also skips **Message Content Intent**, which is enabled under **Privileged Gateway Intents** in the bot's settings.

**Step 2.** One permission is too few. Under **OAuth2 > URL Generator**, the `bot` scope goes with seven: View Channels, Send Messages, Send Messages in Threads, Create Public Threads, Read Message History, Attach Files and Add Reactions.

**Step 3.** Tell readers that **Install for you (user scope)** gives them the plugin in every project, and that `Plugin is now active.` marks completion. Telegram's plugin installs the same way with `/plugin install telegram@claude-plugins-official`.

**Before step 5.** The restart is missing. Add `claude --channels plugin:discord@claude-plugins-official`, followed by `/mcp reconnect plugin:discord:discord`. Add a note that an unresponsive bot during pairing means checking for `--channels`.

**After step 5.** Append `/discord:access policy allowlist`, so that only the paired account can send direct messages.